Inline code suggestions, meaning autocomplete-style code completions, are not a feature of the Claude Desktop Code tab. Claude Code in Desktop works through conversational prompts and explicit code changes. A different kind of suggestion does exist there: after Claude replies, Desktop can suggest your next prompt.